Priya is building a support console in TypeScript. Her backend has already started a conversation with a hosted agent, and she needs to push something into it, read back what has happened so far, and watch what comes out. She keeps looking for those calls on the conversation object itself.

In the Anthropic TypeScript SDK (anthropic-sdk-typescript), that conversation is a beta Managed Agents session, and its traffic is handled one level down, under `client.beta.sessions.events`. The group has three methods, and they cover her three needs: `send`, `list` and `stream`. Each one takes the session's ID, `sessionID`, as its first argument, followed by a params object.

```ts
client.beta.sessions.events.send(sessionID, { ...params });
client.beta.sessions.events.list(sessionID, { ...params });
client.beta.sessions.events.stream(sessionID, { ...params });
```

Because the feature is in beta, all three calls begin with `client.beta`.